**Why history follows a user between Claude for Government organizations**

A user moves to a different Claude for Government organization, opens Claude Desktop, and still sees every earlier conversation and project. Signing in to a second tenant from the same operating system account has the same result. This is expected: history is stored in the application data directory of the OS account, and the app doesn't split it by tenant or organization. An administrator looking for a fix may find `deploymentOrganizationUuid` in the Claude Desktop configuration reference, but that key is for other deployments and should stay out of a Claude for Government configuration profile.